**Which tool does the handoff?**

Sunil has defined two helper agents in his Claude Agent SDK project and is filling in the list of tools that should be approved automatically. He added file reading and his test command, and he wonders whether handing work to a helper counts as a tool of its own.

It does. The helpers are subagents, separate agent instances spawned by the main agent, and Claude invokes them through the `Agent` tool. To auto-approve it along with the others, Sunil includes `"Agent"` in the list. In Python the option on `ClaudeAgentOptions` is `allowed_tools`:

```python
allowed_tools=["Read", "Grep", "Glob", "Agent", "Bash(npm test *)"]
```

TypeScript takes the same array under `allowedTools` in the `query()` options:

```typescript
allowedTools: ["Read", "Grep", "Glob", "Agent", "Bash(npm test *)"]
```

This list is distinct from a subagent's `tools` field, where listing a tool makes it available but doesn't pre-approve it.